A principal investigator proposes a simple fix for dropouts: reuse each person's most recent measurement as their final result. The protocol writer working with him checks Anthropic's clinical-trial-protocol skill, in the anthropics/healthcare repository, and finds that it discourages this. The method is LOCF (last observation carried forward). The skill says it is generally not recommended unless it is the field standard, and notes that it assumes no change after dropout.

An alternative the skill describes is multiple imputation, which fills in missing values several times and pools the resulting analyses. It uses MICE (multiple imputation by chained equations) or a similar method, with 20-50 imputations combined via Rubin's rules. Multiple imputation rests on the assumption that data are missing at random (MAR). Whichever method is chosen, the protocol justifies it from expected missingness patterns and the literature.